A furniture manufacturer's developer is building a weekly report of uploads to Claude that were stopped or went unscanned. An engineer complains that his huge drawing was refused, but it isn't in the report, and the rows that do exist have no file names.

File checks (beta) in Inference hooks, for Claude Enterprise organizations, ask your AI security server for a verdict on uploaded files. They add Activity Feed records for denied files and for files that proceeded because no verdict could be obtained. Such a record says that it concerned a file and holds no other file data.

Three cases leave no record:

* a file refused for its size
* a file refused with no verdict
* a file that proceeds because Anthropic can't read whether the organization may use Inference hooks

If size caused the drawing's refusal, its absence is expected.